The example Interview Stage Map in the interview guide reference of the job-post-builder skill (Anthropic's small-business plugin) pairs four stages with an interviewer and competencies. A recruiter runs the phone screen and assesses communication and baseline fit. The hiring manager interview covers role-specific scope and leadership. A team member holds the peer interview, looking at collaboration and working style. A senior IC (individual contributor) leads the skills/case interview, which tests technical depth and problem-solving.